On Monday morning, staff at a translation agency find that Claude can no longer reach their terminology database, although the MCP server behind it is running. On Friday evening, an Owner had revoked what looked like a leftover certificate authority (CA) on the page of their MCP tunnel in Claude Enterprise. One install of the tunnel stack was still using it.

This is the expected result of a revocation. Every install that still uses a revoked CA starts failing requests immediately. Two actions end the outage: an Owner (Owner or Primary Owner) adds that CA again, or the agency's engineers replace the CA on the affected install. Until one of those happens, the requests keep failing.

Before any later revocation, the engineers print the CA fingerprint for each install (release 3.0.0 or later) and match it against the entries under **Certificates** on the tunnel's page.